**Is bumping the effort level up or down mid-session free in Claude Code? It's the same model, after all.**

Usually not. On most models every effort level has a separate prompt cache, so changing effort partway through a session causes the entire request to be recomputed, and the next turn reads your conversation history with no cache hits. Claude Code asks you to confirm the change first while the cache is still warm. This isn't universal: some models do keep their cached context when effort changes. Unless you know yours is among them, set the effort level at the start of the session.